Picking Claude Opus 4.8 by hand as the refusal fallback for a Claude Fable 5.2 request is possible in the Claude Java SDK. Server-side refusal fallbacks are a beta feature that needs the `server-side-fallback-2026-07-01` header, so the work happens on the beta `MessageCreateParams.builder()`. Leave out `.fallbacksDefault()`, describe each chosen model with its own `BetaFallbackParam`, and hand the list to `.fallbacksOfFallbackParams(...)`.

```java
.addBeta(AnthropicBeta.SERVER_SIDE_FALLBACK_2026_07_01)
.fallbacksOfFallbackParams(List.of(BetaFallbackParam.builder().model(Model.CLAUDE_OPUS_4_8).build()))
```